**After reconnecting to a paused Managed Agents session, why does an approved call still say `ask`?**

*My process restarted. I'm sure I approved this call earlier, so was my approval lost?*

The `ask` value doesn't tell you that. In Claude Managed Agents (beta), a call you've already approved keeps showing `ask` as its `evaluated_permission`.

To see which calls need answers, find the latest `session.status_idle` event and read `stop_reason.event_ids`. Before confirming one again, search the session's events for your earlier `user.tool_confirmation`. In Python, the history comes from:

```python
history = client.beta.sessions.events.list(session.id)
```

Sessions with async tools need extra care, because the idle event's list can be incomplete there.